`"source": "./"` in a `marketplace.json` entry points at the repository root, which lets a Claude Code plugin be published from its own repository. The marketplace file is the JSON catalog that lists the plugin. Save it in `.claude-plugin/` beside the plugin's manifest, `plugin.json`, with one entry that uses this `source`. The entry's `name` should be the same as the `name` in `plugin.json`.

```json
{
  "name": "your-marketplace",
  "owner": { "name": "Your Name" },
  "plugins": [
    { "name": "deploy-helper", "source": "./" }
  ]
}
```